An outside consultant, Greg, is handed the results of an audit on a client's proxy server. One claim looks doubtful, and he wants to follow the code path himself.

The early reachability audit of the attack-surface-analysis skill, part of the Claude Security plugin for Claude Code, stores evidence in two places. Each finding's record is kept under `findings/`, and every other item's trace is kept in `inventory.md`. A trace is the recorded code path from an entry point to the item, and the arrangement lets every claim be checked against its trace. Both follow the layout that the skill's SKILL.md gives.

The report itself arrives as Claude's final message and stands alone. Greg can read it without opening any file, then turn to `findings/` or `inventory.md` for the claim he doubts.